**Using Claude when typing is impractical**

A person rehearsing for an interview or an important conversation wants natural dialogue. A commuter, someone exercising, or someone doing chores may want to learn a new topic without a keyboard. Others want a rundown of the day while getting ready, a way to think out loud about a creative idea, or a chance to talk through a thought as soon as it appears, wherever they are. All of these needs fit Claude voice mode, the beta spoken-conversation feature on Claude Mobile, Claude Desktop, and the web, which is built to work best from a phone.